**Returning "20°C, sunny" to Claude after a thinking tool call**

A weather tool has produced `20°C, sunny`, and the Claude API needs that value linked to the call that requested it. After the user's original question, the request repeats the assistant message. Its reasoning block comes first and stays in even though the `thinking` text is empty, with its `signature` intact:

```json
{
  "role": "assistant",
  "content": [
    { "type": "thinking", "thinking": "", "signature": "EqMBCkYICxIM..." },
    {
      "type": "tool_use",
      "id": "toolu_01CswdEQBMshySk6Y9DFKrfq",
      "name": "get_weather",
      "input": { "location": "Paris" }
    }
  ]
}
```

A user message then supplies the value under the matching id:

```json
{
  "role": "user",
  "content": [
    {
      "type": "tool_result",
      "tool_use_id": "toolu_01CswdEQBMshySk6Y9DFKrfq",
      "content": "20°C, sunny"
    }
  ]
}
```

The question and these two entries, in that order, form the `messages` array.